Each night, a job maintained by Wen, a site reliability engineer at an approved platform, needs to answer one question: is the list we already hold still the latest one?

Wen does not need to compare files to find out. The Claude API's beta List Eligibility Lists endpoint returns the versions of the eligibility list named by `policy`, ordered newest first:

```
GET /v1/user_profiles/eligibility_lists
```

Because of that order, sending `limit=1` yields just the newest version. The job then compares the returned `id` with the `id` of the version it has stored. A match means the newest version has not changed, and a different `id` means it has. Only platforms that Anthropic has approved for this can call the endpoint.